**Q: I've got three or four edits to make to my AI governance profile. If I list them all to customize, it applies them in one batch, yes?**

Not in a batch. The `/ai-governance-legal:customize` skill in Anthropic's claude-for-legal repository tells Claude to take multiple changes one at a time and confirm each before moving to the next. Every change follows the same five steps:

1. Show the current value.
2. Ask for the new value.
3. Explain what changes downstream.
4. Confirm.
5. Write it to the config.

Asking for several edits doesn't send you back through setup, since the skill also instructs Claude not to re-ask the whole cold-start interview.